A law-school study app asks twelve questions about the same long casebook chapter. To be quick, the developer sends all twelve calls at the same instant, each starting with the identical chapter text and a cache marker. The bill shows twelve full-price inputs and no reuse.

This is the concurrent-request timing rule of Claude prompt caching, the Claude API feature that reuses a prompt prefix marked with `cache_control`. A cache entry becomes readable only after the first response begins streaming. When N requests with identical prefixes leave together, each arrives while the others are still writing, so none can read and all N pay full price. The matching prefix is not at fault; the timing is. The study app should hold back eleven calls until the first one has started streaming its answer.